**Q: My friend at another company gets both "Allow" and "Allow with review" when Claude Tag wants her personal connectors. I only get one of them. Is something broken?**

It may be your organization's choice. On the Enterprise plan, an Owner of the Claude organization can remove one of the two Allow choices from the prompt that Claude shows before using your personal connectors (tools from your own Claude account) in a channel.

The two choices differ in when you see responses. Allow posts directly and holds only responses that look sensitive, using a check that can miss things. Allow with review shows you every response for approval before posting. Either one can be the choice that an Owner removes.